`image.registry` is the `cma-sandboxes` Helm chart setting that points a Claude Managed Agents sandbox install on Kubernetes at your own registry. To fill that registry with images you built, check out `anthropics/anthropic-cli` at the release's tag, `sandboxes-v<version>`, and push both images under the release's version:

```sh
TAG=<version>   # the release's version, which is the chart's
docker buildx build -f sandboxes/dispatcher/Dockerfile -t "REGISTRY/cma-dispatcher:$TAG" --push sandboxes
docker buildx build -t "REGISTRY/cma-sandbox:$TAG" --push sandboxes/image
```

Then put `REGISTRY` in `image.registry`.